A real-estate listing assistant is moving from Claude Haiku 5.5 to a larger model, and the team assumes that an accidental cache break will hurt in the same proportion as before. It won't.

When a change invalidates Claude's prompt cache, the affected prefix is written instead of read. A 5-minute cache write costs 1.25x the input price, but the read price depends on the model, so the gap at list prices differs:

| Model | Read price | Write versus read |
| --- | --- | --- |
| Claude Haiku 5.5 | 0.1x input | 12.5 times |
| Claude Opus 5.5, Claude Sonnet 5.5 | 0.05x input | 25 times |
| Claude Fable 5.2, Claude Mythos 5.2, Claude Fable 5.1, Claude Mythos 5.1 | 0.025x input | 50 times |

Moving to Claude Sonnet 5.5 doubles the ratio, and Claude Fable 5.2 quadruples it.